A film subtitle translation service groups its jobs into batches on the Claude API. One thriller's dialogue has been refused before, so a developer gives just that request a list of backup models, reasoning that at worst this one item fails. Instead, no subtitles arrive for any film.

The backup list was set through `fallbacks`, the field of server-side fallback (beta, `server-side-fallback-2026-07-01`), which batch requests don't support. The rejection isn't limited to the offending item. When any request in a batch sets `fallbacks`, the API turns down the whole batch with a 400 `invalid_request_error`:

```text
requests[{index}] (custom_id='{custom_id}'): The `fallbacks` parameter is not supported for batch requests.
```

The developer deletes the `fallbacks` field from the thriller's request and submits the batch again. Any batch requests that are then refused get retried as a separate step.